Two conditions must both hold before a Claude Enterprise member is left out of Inference hooks inspection, in which the organization's AI security server allows or denies requests. The member has to be assigned an excluded role, and the member has to be set to **Custom roles**. What gets exempted is the user's interactive sessions. Built-in roles can't be excluded, only custom roles that the organization made itself. To choose them, turn on **Limit by role** under **Who is inspected** and use the selector labeled **Select roles to exclude**.